**After a PHI incident we removed the channel's scope and deleted the workspace notes in Claude Tag. How do we get rid of anything left over?**

Send a deletion request to privacy@anthropic.com. The admin controls in Claude Tag, the Claude app that works in Slack channels, don't delete everything it may have retained. What can remain includes the workspace's stored memory, plus any transcript in a different channel whose session came across the message through search. Ask Anthropic to delete the retained data those controls leave behind, and give three details about the message containing the protected health information (PHI): the workspace, the channel, and the time it was posted.